**Q: How does a user switch a Claude Desktop device that has a managed profile over to our Enterprise Admin Console?**

The device needs Claude Desktop 2.37337.0 or later. A managed profile means a macOS configuration profile, a Windows registry policy, or the Linux `/etc/claude-desktop/managed-settings.json` file. The user follows three steps:

1. If the profile sets an inference provider or bootstrap keys, choose **Log out** from the account menu, then **Or sign in with Claude.ai**.
2. Sign in to your organization.
3. If the app asks **Which organization do you want to work in?**, choose your organization. Otherwise, restart the app when it asks.

The device then stays on the console's configuration at later launches.